**Q: Install commands for PHP, Ruby, and Rust, please. Target is Claude Models on Google Cloud (Anthropic managed).**

PHP installs the Anthropic SDK alongside `google/auth` through Composer:

```bash
composer require anthropic-ai/sdk google/auth
```

Ruby likewise installs two gems in one command:

```bash
gem install anthropic googleauth
```

Rust takes two commands, one adding `anthropic` with the `google-cloud` feature and one adding `tokio` with the `macros` and `rt-multi-thread` features:

```bash
cargo add anthropic --features google-cloud
cargo add tokio --features macros,rt-multi-thread
```

After installing, the SDK client for Claude Models on Google Cloud (Anthropic managed) is `Anthropic\GoogleCloud\Client` in PHP, `Anthropic::GoogleCloudClient` in Ruby, and `google_cloud::Client` in Rust. The client is in beta, and it resolves your Google credentials for you.